When a session for a blank agent on a self-hosted Claude Managed Agents server stops progressing at its first tool call, one cause is the environment that was selected. Built-in tools like `bash` aren't executed until something polling that environment runs them, and until then the call waits. The component that polls and runs the tools is called a worker.